A developer automating a school's desktop timetable program already stops when one of Claude's queued actions fails. His Python code simply uses `break`, so the leftover requests from that turn get no reply at all.

In the Claude API's computer use tool (`computer_toolset_20260801`), several calls in one turn form a batch action. Actions skipped after a failure are not run, but each still receives its own `tool_result`, with `is_error: true` and the halt text as content:

```json
{
  "type": "tool_result",
  "tool_use_id": "toolu_01Sb4g7TkY9wLu3pX6zM8eQc",
  "toolset_name": "computer",
  "content": "Not executed: an earlier computer action in this turn failed.",
  "is_error": true
}
```

He should replace the `break` and keep looping, producing this result for every remaining computer block with that block's own ID. If a batch of four fails on the second action, Claude receives four results: one success, one error describing the failure, and two carrying the halt text.